Trying to clear a feature by nulling its field has the opposite effect for dynamic workflows, the Claude Managed Agents (beta) capability that lets an agent start workflow runs. On an agent of type `multiagent_20261001`, workflows end up enabled in all three cases where the null is sent: at creation, when the agent is switched to that type, and in a later update, where it turns them on. The value responsible is `workflows: null`. An agent that should not run workflows needs an explicit value instead:

```
workflows: {"type": "disabled"}
```